"The log says this chat was created, so why can't I fetch it?" asks a developer who is building a knowledge-search tool for a landscaping supplier on Claude Enterprise. The tool assumed that every logged chat or upload still had content behind it.

In the Compliance API, events and content run on separate clocks. The Activity Feed, which logs resource events such as chat creation and file uploads, retains 6 years of activity independently of the organization's content retention policy. Chat, file and project content follows the retention rules configured for the organization. Those rules are indefinite by default, but a user can delete content sooner, and chat content that a user deletes in claude.ai cannot be recovered through the Compliance API.

The search tool should tolerate events whose content is gone, and it should export anything it needs before deletion.